**Service accounts in the Claude API**

A service account in the Claude API is a named identity for a workload rather than for a person. It belongs to one organization and exists so that workload identity federation rules have something to target. The object is a pure identity, made up of a name and an organization. Authorization lives on whatever references the account, which means the federation rules.

An organization adds one through the Create Service Account endpoint, `POST /v1/organizations/service_accounts`, whose full address is `https://api.anthropic.com/v1/organizations/service_accounts`. The path contains no organization identifier, and the new account is created in the caller's organization. The response includes an `id`, which is a tagged ID: an identifier that begins with a prefix marking its kind. Service account IDs begin with `svac_`, as in `svac_01SDCCSbTxrXDpWc1phhtcfK`. The `id` is separate from the `name`, which is a slug chosen by the admin, such as `ci-deploy-bot`.

Each service account also carries an org-level role in its `organization_role` field, either `developer` or `admin`. That role sets a ceiling on what a token can do. A token with the `org:admin` scope can do only what the service account's roles allow, so the scope alone does not settle which actions are possible. Federation rules that grant `org:admin` are managed in the Console.

Two questions are therefore answered in two places. The service account says who the workload is, while the federation rules that reference it hold the authorization.